**I figured an error's code and type come back as plain strings in every Claude SDK. True for Java and Ruby?**

Not in those two. In the Claude API Java SDK, `errorCode()` and `type()` each return an `Optional`, so you unwrap the value before you use it. An empty result is a case to plan for, because only some errors carry an error code.

In the Ruby SDK, `error_code` and `type` are symbols, and a comparison against a string won't match:

```ruby
e.type == :rate_limit_error    # compare with a symbol
e.type == "rate_limit_error"   # never true
```

When an error has no code, or has one you don't recognize, fall back to its type or HTTP status.